Bigdata.com's Claude marketplace listing describes company research with the line "Read every 10-K so you don’t have to." A 10-K is a company's annual report filed with the SEC. According to the listing, a user can ask about a company and get the filings, transcripts and estimates that matter, ranked, cited and collapsed into one answer.